**Tasks dominated by writing output**

A Claude API task spends its seconds in two places: a fixed cost paid on every call, and the time needed to write output tokens. If the second part is the larger one, a model that emits tokens more quickly will tend to finish sooner. Moving down from Opus 5.5 to a smaller model such as Sonnet 5.5 or Haiku 5.5 usually gives that higher rate. The gain isn't guaranteed, because a smaller model may write more tokens for the same work.